**Finding a way around the Zoom Video SDK for Linux**

A developer who needs to know where a given capability lives in the Zoom Video SDK for Linux is pointed first to its structure. The advice is that learning how the SDK's objects nest under a single top-level object unlocks navigation of the whole SDK, because the design is a hierarchical singleton pattern. This guidance comes from the video-sdk skill of the Zoom plugin, found among the partner-built plugins in Anthropic's knowledge-work-plugins repository.